A developer on a translation-workflow tool hesitates over the last API call of a storage shutdown. She fears that it will wipe the company's Amazon S3 bucket, along with files that colleagues still want.

In Enterprise Frontier Safeguards (EFS), a beta feature of Claude Platform, the object being deleted is the External Storage. It is Anthropic's record of a customer-owned bucket and is separate from the bucket itself, so deleting it removes nothing from the bucket. The Admin API call in the Python SDK takes the record's ID and returns an object carrying the deleted `id`:

```python
client = anthropic.Anthropic()

deleted = client.beta.organization.external_storage.delete(
    "estrg_01SDCCSbTxrXDpWc1phhtcfK"
)

print(f"id: {deleted.id}")
```

The outcome depends on the bucket's status. An `active` bucket is refused, so she detaches it from every workspace first and keeps it while it drains.